**How Anthropic's project security review changed: a timeline**

A project security review (PSR) is the planning-stage check in Anthropic's software development lifecycle. The sequence below follows Deputy CISO Jason Clinton's account of July 21, 2026, which does not date the individual steps.

**Original purpose.** The PSR was designed to catch security issues before a coding process that was lengthy and expensive. An issue found at that point saved months of re-development.

**First automation.** Among the security team's earliest automations was a simple web application powered by Claude Opus. It took in a project design document, analyzed it against the MITRE ATT&CK framework, identified potential vulnerabilities and suggested mitigations.

**Added context.** The team connected the application to an internal knowledge index spanning organization-wide policies, past decisions and related systems. This improved the team's understanding of potential risk and captured information missing from the PSR. Clinton says this one implementation saved the majority of the application security (AppSec) team's time. Creating a Claude Code skill let Claude fan out further and collect additional context wherever it lived.

**Conditional self-approval.** After the security team gained confidence that Claude was accurate in assessing risk, it let teams approve their own project. The condition was that Claude deemed the launch low enough risk.

**As of July 2026.** Multiple prototypes of major features can be created in hours, which in Clinton's view makes detailed architectural review a less critical gate than it once was. He presents the link to the knowledge index as a way of capturing context that could otherwise be missed, without adding an unnecessary speed bump.